# Worked example: writing up three platform results

Suppose an advisor is using Claude for Financial Advisors, Anthropic's plugin for Claude Cowork, and a connected platform returns three things about a household's portfolio: an exposure breakdown by asset class, a closest-model match and a set of stress-scenario results. The plugin's rules in `partials/rules/platform-analytics.md` tell Claude how to put each of them into a document.

**Step 1: the breakdown.** The platform has returned one row for each bucket, here each asset class. Claude is instructed to quote those rows one by one, as they came back. Adding several rows together into a new total would break the rule, which says a breakdown is "never re-aggregated into a total of your own." The platform's figure is the one to use, and Claude is not to recompute it.

**Step 2: the closest model.** This result identifies the model that the platform finds nearest to the portfolio's equity split, its share in equities. A compliant sentence says that the named model is the platform's nearest match. A sentence declaring that the household's split is right, or that it is wrong, would turn the match into a judgment, and the rules exclude that.

**Step 3: the scenarios.** Each result is a shock that the platform applied to the holdings it analysed. Claude is told to state plainly, wherever the results are reported, that they are hypothetical shocks and not a forecast. If the same result appears twice in the document, the statement goes with it both times. No scenario may be written up as what will happen to the portfolio.